**`double_click` and `BrowserDoubleClickInput`**

`double_click` is a tool in the Claude Messages API's browser toolset that double left-clicks at a viewport coordinate or on an element by reference. Its input, `BrowserDoubleClickInput`, has three fields. `target` is a `BrowserClickTarget`, meaning a coordinate or an element reference. `modifiers` is an optional key chord held for the duration of the action, for example "shift", "ctrl+shift" or "cmd+alt". `tab_id` is optional and defaults to the active tab when omitted.

```json
{
  "target": { "type": "ref", "ref": "ref_7" },
  "modifiers": "shift"
}
```